**MeetGeek MCP Server: how many tools, and what are their exact names?**

Eight tools are listed for the MeetGeek MCP Server in the Claude marketplace:

- `meetings`
- `meetingDetails`
- `transcript`
- `highlights`
- `summary`
- `insights`
- `teamMeetings`
- `uploadRecording`

The multi-word names use camelCase, and `transcript` and `summary` are singular while `meetings`, `highlights` and `insights` are plural. The server is an MCP server for MeetGeek API integration, and its listing describes the features it exposes as meeting management, detailed metadata, full transcripts, summaries, highlights, insights, team-level views and recording uploads.